A cost forecast for a hosted Claude agent that counts only tokens misses one of two charges, because the time a session spends running is billed as well. This pairing of tokens and session runtime is how Claude Managed Agents is priced. Before using Anthropic's published rates for either component, confirm where the usage happens. If the agent runs through Amazon Bedrock, AWS does the billing and the Managed Agents rates on Anthropic's pricing page are the wrong numbers to use.